Priya, a backend developer, signed in to Claude Code with her Console account and has worked in the terminal all week. When she tries to hand a job to a cloud session, she is turned away with a note about her login.

Claude Code cloud sessions require a claude.ai sign-in. They are not available with a Console sign-in, and Claude Code says so in either of two messages:

```
Cloud sessions aren't available with this Console sign-in. They need a claude.ai sign-in.
```

```
Cloud sessions need a claude.ai sign-in
```

Retrying the same request under the Console sign-in does not meet the requirement, because the kind of sign-in is the problem. Priya needs to sign in to Claude Code with claude.ai and then start the cloud session again.